**Q: I remember the Claude Code error starting with "Fable 5 limit reached". My teammate's says "Fable limit reached" and mentions Fable 5.2. Is that a different problem?**

It is the same error, which Claude Code shows when the Fable usage-credits consent prompt is dismissed or closes unanswered. `Fable 5 limit reached` was the opening before v2.1.257, and later versions begin with `Fable limit reached`.

The text also names the Fable model that the session uses. On Fable 5.2, it reads `continuing on Fable 5.2` or `Fable 5.2 now uses usage credits`.

There is one more variation. With Remote Control connected, the two messages that say "the prompt to confirm went unanswered" can end with this text instead:

```text
Claude stopped here · send a message to be asked again, or switch models
```